The ARAG Spain connector for Claude, listed as ARAG Spain Insurance Products, has stated limits on what it does. It does not issue policies, collect payments, submit applications or leads, manage claims or confirm insurance acceptance. For users who want to learn more or to continue the purchase process, it provides approved ARAG Direct Sales contact details together with opening hours.